No browser redirect takes place when a user authorizes a Zoom App on opens after the initial install, since approval happens in a Zoom popup. The frontend brings this about by calling `zoomSdk.authorize({ codeChallenge, state })` after `zoomSdk.config({...})`. An authorization code arrives through the `onAuthorized` event and is passed to the app's backend, where it is traded along with the `code_verifier` for tokens. The Zoom Apps architecture reference in the partner-built Zoom plugin (Anthropic's knowledge-work-plugins GitHub repository) labels this flow In-Client OAuth.